**Q: Is `/claude-api build-eval` useless in an environment that lacks the `AskUserQuestion` tool?**

It still works, with a different way of asking. `AskUserQuestion` is the tool that the workflow normally uses to gather decisions, such as the grader type or where the inputs come from. With it, up to four related questions arrive in one batch, each with two to four options. When the tool isn't available, as happens in headless runs, the workflow falls back to asking one short question at a time. You answer each before the next one comes. The two sign-offs are always needed: the eval's inputs and its grading method each wait for a clear yes from you before anything is built on them.